The monthly spend cap is mandatory for people who link an organization to a Linked billing app (Claude Platform OAuth, beta) before the app is live. Each such person has to set one, and its amount must be $50 USD or less. This requirement applies to links made while the app isn't live.